The Files API is the part of the Claude API that handles files. It covers three activities: uploading a file, downloading a file, and referencing a file in messages sent to Claude. Files can also expire, and the parameter that controls expiration is `expires_in_seconds`. A developer who needs to manage how long an uploaded file lasts uses that parameter.